**Step 6 of the `v1beta1` move under an admission policy**

Step 6 updates owner references when self-hosted Claude Managed Agents moves to the Agent Sandbox `v1beta1` API on GKE. If an admission policy refuses its Secret edits, drop `secrets,` from the resource list:

```bash
for object in $(kubectl -n cma get pvc,pods,services -o jsonpath='{range .items[?(@.metadata.ownerReferences[0].apiVersion=="agents.x-k8s.io/v1alpha1")]}{.kind}/{.metadata.name} {end}'); do
  kubectl -n cma patch "$object" --type=json -p '[{"op":"replace","path":"/metadata/ownerReferences/0/apiVersion","value":"agents.x-k8s.io/v1beta1"}]'
done
```

From then on, whenever a sandbox from before the move is deleted, also delete the Secrets whose names start with `<sandbox-name>-nonce`. Skipping that leaves its session unable to get a new sandbox.